**Account setup and IAM scope for Claude on Amazon Bedrock**

Enabling your models in the AWS account is one requirement for a self-hosted Claude Managed Agents server set to `inference.provider: bedrock`. Authorizing the server's signing identity is another, and that authorization must cover inference profiles as well as models, for every one that your agents use. The two permissions that allow those calls are `bedrock:InvokeModelWithResponseStream` and `bedrock:InvokeModel`.